When a plugin upload succeeds but Claude Tag doesn't use the new skills in any Slack channel, the attach step may be what's missing. Uploading a `.zip` or `.plugin` archive doesn't attach the plugin anywhere. An admin still has to add it to a bundle or add it for all of Slack before channels get it. Until that happens, the plugin and the skills it bundles are only in the organization's catalog.